Switching between the client's log and the proxy's log on a Helm install of a Claude Enterprise MCP tunnel means changing the container that follows `-c`. The label selector, `--prefix` and `--tail=-1` stay the same:

```bash
kubectl -n mcp-tunnel logs -l app.kubernetes.io/component=gateway -c tunnel-client --prefix --tail=-1 --since=15m
kubectl -n mcp-tunnel logs -l app.kubernetes.io/component=gateway -c mcp-proxy --prefix --tail=-1 --since=15m
```

If your install has its own name, substitute it wherever steps and commands, linked pages included, use the default. Except where a step differs, that default is `mcp-tunnel`, used with `values.yaml`. Research preview tunnels qualify from release 3.0.0.